**Q: Attached my CMEK key this morning to a busy workspace on Claude Platform on AWS. Everything written since then is under my key, right?**

Not necessarily. On Claude Platform on AWS, and on Claude Platform too, a customer-managed encryption key (CMEK) attached to a workspace that is already in use can take up to a day to take effect. Whatever the workspace writes during that gap stays under Anthropic's key, and it isn't re-encrypted later, since your key protects only data written after it takes effect. To avoid the gap, Anthropic recommends a new workspace: a key attached before a workspace's first request takes effect with that request.